The webinar ended on Tuesday, and by Friday Lena's manager wants to know whether it was worth the effort. Lena, a marketing analyst, needs to see who showed up, what people wrote during the talk and how to reach them afterward, and she wants that information in the processes her team already uses.

Livestorm's plugin for Claude handles sessions that have already taken place. Its Claude marketplace listing says it can pull attendance, chat and contact data from sessions that already ran, so that users can measure event impact and feed the data into their workflows. Lena could start with a request modeled on the listing's own example: "Pull attendance and registration numbers for last month's events so I can calculate the show-up rate."